**If Claude Code's engine already has a noun that my mod also adds, I assume the mod's contract file replaces the engine's declaration. Right?**

No. The noun contract, meaning the `types/index.d.ts` where a Claude Code mod keeps the types of a noun it adds to `$`, is the only place where the mod declares that noun. That rule limits the mod, which should not declare the noun a second time anywhere else in its code. An engine that has the same noun declares its own version, and it does so in `claude-code.d.ts`. So there is one declaration per owner: the mod's in its contract, and the engine's in `claude-code.d.ts`.